Mei is sketching the client for a travel-planning agent. Her list of things the app must tell the agent keeps growing: chat text, a stop button, approvals, answers from lookups. She has started drawing a separate route for each.

One route covers them all. In Managed Agents (beta) on the Claude API, `POST /v1/sessions/{session_id}/events`, the Send Events endpoint, accepts seven kinds of event in its `events` array:

1. A user message, `user.message`.
2. An interrupt that pauses the agent, `user.interrupt`.
3. A tool confirmation that allows or denies a tool request, `user.tool_confirmation`.
4. A custom tool result, `user.custom_tool_result`.
5. An outcome definition, `user.define_outcome`.
6. An agent-toolset tool result, `user.tool_result`, valid only on `self_hosted` environments.
7. A system message, supported only on models that accept mid-conversation system messages.

Mei's stop button maps to the interrupt, and her approvals map to tool confirmations.